**Tracking a preserved-thinking stopgap per session**

A team that lets the Claude API drop mismatched thinking blocks while it hunts an edit needs a number to watch. For each session, tally the responses in which the `input_transformations` field holds a `prefix_binding_mismatch` entry. Evals on the team's own workload should come before any reliance on dropping. The mode in question is `"drop_block"`, set through `thinking.block_binding.prefix_mismatch_behavior` with the `thinking-binding-controls-2026-08-01` beta. Measurement, temporary cover and deliberate drops after a self-written summary are valid uses; permanently masking a recurring edit is not.